**Q: I've used AI tools for a while and want to write better prompts for my creative projects. Is prompting what "AI Fluency for Creative Work" on Claude Academy focuses on?**

Prompting is not where this course puts its attention. "AI Fluency for Creative Work" describes its work as upstream of prompting, which means that it deals with the choices that come before a prompt. Its position is that by the time a creator writes a prompt, the important decisions have already been made. The course concentrates on those earlier decisions, namely whether and how to use AI in your creative practice, and it gives you analytical tools for making them deliberately.